**Diagnosing Unexpected Behavior in Claude Code 2.1.286**

Several behaviors in version 2.1.286 of Claude Code, Anthropic's agentic coding tool, depend on a condition. This guide pairs each observation with the rule behind it.

**A failing model call stops sending requests.** Retries of failed API requests were reworked in this release so that one limit covers the whole model call. On the default retry settings, the ceiling is 14 requests for a failing call.

**An autocompact-thrashing error appears.** Read the error text for a mention of a fallback. Both this error and the model fallback notice now say when a fallback dropped the context window from 1M to 200K tokens.

**WebFetch prompts for a claude.ai artifact link in one session and not in another.** Check whether the session's network access is on. WebFetch follows the same pattern as the Artifact tool's read: it shows no artifact prompt with network access on, and asks once per artifact with it off.

**A yes from auto mode did not settle an artifact question.** Where only the user can answer, an auto-mode yes no longer counts.

**The `verify` skill comes up before some commits but not others.** If the project skills or user skills include one named `verify`, Claude Code's commit guidance tells Claude to run it right before committing. The guidance excludes commits that are docs-only or tests-only, so look at what the commit contains.